# Organization-Owned and Member-Owned Plugins Compared

The Claude platform's beta organization Plugins API distinguishes Plugins by owner. The type `BetaPluginOwnerType` is either `"organization"` or `"user"`, and some endpoints are defined for one kind of Plugin only.

| | Organization-owned Plugin | Member-owned Plugin |
|---|---|---|
| Audience mechanism | Installation settings, which say which members the Plugin is for | Shares given by the Plugin's owner |
| Listing path | `GET /v1/organizations/plugins/{plugin_id}/installation_settings` | `GET /v1/organizations/plugins/{plugin_id}/shares` |
| Order | Most recently created first | Most recently granted first |
| Possible targets | The whole organization or one RBAC Group | Every member of the organization, an RBAC Group, or one member |

Installation settings can be written as well as read. `POST /v1/organizations/plugins/{plugin_id}/installation_settings/{target}` sets or changes the setting for the organization or for one RBAC Group, and a `DELETE` request to the same path removes the Plugin's own setting for that target. The API's `BetaPluginInstallationPreference` type allows `"required"`, `"auto_install"`, `"available"` or `"not_available"`.

Deletion treats both kinds alike. `DELETE /v1/organizations/plugins/{plugin_id}` works on a Plugin of the organization or of a member, and a member's departure from the organization does not exclude that member's Plugin. The call permanently removes the Plugin and all of its versions, just as an administrator's deletion in claude.ai does.

Owner type should not be confused with `BetaPluginReach`, a different type whose values are `"contained"`, `"privileged"` and `"remote"`.